# Code review: an extraction schema for Claude ad moderation

This review covers a draft schema for the pipeline described in the Claude Cookbook guide "Content policy enforcement with Claude". In that pipeline, Claude extracts typed fields from ads and a model-free rule engine applies rules to them. The draft's types include:

```json
{
  "properties": {
    "apr_disclosed": {"type": "boolean"},
    "price_or_rate_shown": {"type": "boolean"},
    "text_coverage": {"type": "string"}
  }
}
```

Each field's description in the draft is just two or three words.

**Comment 1: make `apr_disclosed` nullable.** Use `"type": ["boolean", "null"]`. "Couldn't tell" is a legitimate extraction result, and a plain boolean leaves no way to express it. The engine uses three-valued logic, where a value can be true, false or unknown, and it handles null differently from `false`.

**Comment 2: bound the judgment in `text_coverage`.** This field should be an enum of `low`, `medium` and `high`. The schema is the contract between the model and the engine, and it is where you decide how much judgment to permit. An objective fact like `price_or_rate_shown` is fine as a boolean, and a judgment field needs defined limits.

**Comment 3: rewrite the descriptions.** They have two readers. Claude follows them as extraction instructions at runtime. The compiler, the Claude stage that turns policy clauses into rules, reads them to decide which field a clause maps to. Write each one as if briefing a careful reviewer.

**Comment 4: check coverage against the policy.** The schema is the full set of facts that can be known about a piece of content, and everything in the pipeline builds on it. Go through the policy clauses and confirm that the content facts they depend on are listed.